**A Python service that picks up agent jobs around the clock**

A sports analytics company receives match data at all hours, and its agent processes the files on a company server. The developer wants a Python process that stays up and takes each job from the queue.

The Anthropic Python SDK provides `EnvironmentWorker` for Claude Managed Agents self-hosted sandboxes (beta). Run as an always-on worker, it polls the queue continuously. It authenticates with the environment key, which goes to the client as `auth_token` and to the worker as `environment_key`.

```python
import asyncio
import os
from anthropic import AsyncAnthropic
from anthropic.lib.environments import EnvironmentWorker


async def main() -> None:
    environment_key = os.environ["ANTHROPIC_ENVIRONMENT_KEY"]
    environment_id = os.environ["ANTHROPIC_ENVIRONMENT_ID"]
    async with AsyncAnthropic(auth_token=environment_key) as client:
        worker = EnvironmentWorker(
            client,
            environment_id=environment_id,
            environment_key=environment_key,
            workdir="/workspace",
        )
        task = asyncio.create_task(worker.run())
        await task


asyncio.run(main())
```

Both environment variables must be set, and `/workspace` must already exist and be writable. Keeping `task` lets him cancel it later for a clean shutdown.